When people approve a sign-in with Claude (a beta feature), they see a name that you chose while registering, entered as **App name**. The same form takes your client type under **Authentication mode**, a **Redirect URI**, and a single selection under **What the app can do**, namely **Sign in with Claude for individuals**. You also agree, for your organization, to the terms that govern the feature, the Linked Identity Terms. To reach this form, click **Create** on the OAuth apps page of the Claude Console.